**Building a lint rule for UI strings.** Our app integrates Claude Managed Agents, and I want CI to flag product names that Anthropic doesn't let partners use. What goes on the list?

Four names belong on it:

- "Claude Code"
- "Claude Code Agent"
- "Claude Cowork"
- "Claude Cowork Agent"

Partners that reference Claude in a Claude Managed Agents (beta) integration may not use any of them. Avoid flagging the word "Claude" everywhere, since some uses are allowed: "Claude Agent", "Claude" inside a menu already labeled "Agents", and "{YourAgentName} Powered by Claude" for an existing agent name. A string check also won't catch everything, because Claude Code-branded ASCII art and visual elements that mimic Claude Code are disallowed too.